**I've been reading Anthropic's "Building effective AI agents" guide, and my impression is that its patterns are a starting point and the final design still depends on our own situation. Have I got that right?**

Yes, that matches what Anthropic says. The guide describes its frameworks and patterns as "a solid foundation", and adds that your specific implementation will depend on three things about your organization: its risk tolerance, its resource constraints, and how ready it is for autonomous systems. Two companies could therefore read the same patterns in "Building effective AI agents" and arrive at different agent implementations, because they accept different levels of risk, have different resources, or differ in readiness for autonomy.